Memory in an always-on agent, the store that maintains continuity between its separate periods of work, should only hold what the agent can't look up again. That is the rule of thumb in Anthropic's guide "Building always-on agents," published November 13, 2026. If something already lives in another system, such as an issue tracker, the guide says to save a pointer to it instead of the content itself.